Sending `user.interrupt` to a Claude Managed Agents (beta) session that is paused at its session budget has no effect, since the event is accepted and then ignored. At any other time during an active outcome, the interrupt produces an evaluation result, whether or not grading against the rubric has begun. The client sees a `span.outcome_evaluation_end` event whose `result` is `interrupted`.